An IT administrator at a logistics firm is forwarded an incident report from @Claude whose last line suggests connecting a tool. She is willing to let Claude look at that system but not change it, and asks whether that would be enough.

According to the README of the `claude-tag-oncall` plugin (`anthropics/claude-tag-plugins`), it is enough for investigating. Agent connectors, the connections a workspace admin sets up under Claude's own identity, let Claude investigate and resolve issues on its own, and even read-only access covers the whole investigating side.

That also explains the line she received. When an investigation had to lean on pastes and exports from people in the thread, the final report ends with one line recommending an agent connector for the tools that were missing. She can respond by adding a read-only connector for that tool.